The Interceptors Working Group of the Model Context Protocol (MCP) was formed in response to fragmentation. Its charter, dated 2026-04-21, describes an ecosystem that is developing a sprawling landscape of sidecars, proxies, and gateways for cross-cutting concerns. These components are largely non-reusable and non-interoperable, which the charter calls an M × N integration problem. The group's answer is to define interceptors as a new MCP primitive through specification extensions and reference implementations.